**Worked example: designing an MCP server for an issue tracker**

Suppose a team wants AI agents to turn discussion threads into tracked issues through a Model Context Protocol (MCP) server. Anthropic's recommendations from April 22, 2026 guide four decisions.

**The tools.** A first draft mirrors the API: `get_thread`, `parse_messages`, `create_issue` and `link_attachment`. The agent would have to stitch four primitives together. Anthropic says a single `create_issue_from_thread` tool beats that set, and that a few well-described tools grouped around intent consistently outperform exhaustive mirrors. The team ships the single tool.

**The sign-in.** The tracker requires OAuth, so the team adopts CIMD (Client ID Metadata Documents) for client registration. The latest MCP spec supports it and Anthropic recommends it, citing a fast first-time auth flow and far fewer surprise re-auth prompts. It was supported in the MCP SDKs, Claude.ai and Claude Code.

**The missing detail.** A call arrives without a required parameter. Elicitation lets the server pause mid-tool call and ask the user. In form mode, which is broadly supported, the server sends a simple schema and the client renders a native form; the same mode can confirm a destructive action or disambiguate options. For downstream OAuth, a payment, or a credential that should never transit the MCP client, URL mode hands the user to a browser. It was supported in Claude Code at that date, with more clients in progress.

**The result.** Rather than answering with text alone, the tool can use MCP Apps, the first official protocol extension, to return an interactive chart, form or dashboard inline in the chat. Claude.ai, Claude Cowork and many other AI tools support it, and Anthropic says servers that ship MCP apps tend to see meaningfully higher adoption and retention.